With six days left on the server certificate, a construction firm's developer considers repeating the whole first-time bootstrap for the tunnel to its site-schedule MCP server. That would mean another round of calls to the Claude API for what is only an expiring certificate.

A narrower command fits. In MCP tunnels on Claude Platform, a research preview, `setup renew-cert` issues a new server certificate signed by the stored CA (certificate authority) and makes no API calls.

```bash
docker compose run --rm setup renew-cert --output dir:/path
```

It has three flags. `--output` is the destination, `dir:/path` or `k8s-secret:NAME`, and it is required outside a Kubernetes pod. `--cert-duration` sets the new certificate's validity and defaults to `2160h` (90 days). `--renew-before` skips renewal if the existing certificate has more than that duration remaining, and its default of `0` always renews.